**Routes and `values.yaml` for a Claude Enterprise MCP tunnel on Helm**

When a Claude Enterprise MCP tunnel is deployed to Kubernetes with Helm, every pod runs two components: the tunnel client and the proxy. The chart uses the word `gateway` for both the pods and the proxy, so proxy configuration appears under a `gateway` key.

A route pairs a name with the internal URL of a server, and the stack needs at least one. Route names consist of lowercase letters, digits, and hyphens. The URL takes the form `scheme://host:port` and has no path. If it begins with `https://`, the proxy settings must also contain `include_system_cas` or a mounted `ca_file`.

Only two kinds of destination belong in the route list. The first is an MCP server that requires OAuth. The second is that server's authorization server, when sign-in needs it. The authorization server needs a route for OAuth sign-in through the tunnel if it sits inside your network or if its source-IP allowlist blocks Anthropic.

A basic file looks like this:

```yaml
tunnel:
  id: tnl_01...
  domain: abc123.tunnel.anthropic.com
  connectTokenSecret: tunnel-connect
certificates:
  setupTokenSecret: tunnel-setup
gateway:
  config:
    routes:
      docs: http://docs-mcp.example.corp:8080
      search: http://10.0.12.7:9000
```

`tunnel.id` and `tunnel.domain` identify the tunnel that an Owner created in claude.ai. No token is written in the file. `tunnel.connectTokenSecret` and `certificates.setupTokenSecret` hold the names of Kubernetes Secrets, `tunnel-connect` and `tunnel-setup`, and the tokens are stored in those Secrets. The two entries under `gateway.config.routes` define routes named `docs` and `search`.